**Troubleshooting: the starter chatbot replied about the documents, but no tools exist yet**

*Applies to:* the starter version of the command-line chatbot in Claude Academy's course "Building with the Claude API", which teaches the Model Context Protocol (MCP).

*Symptom.* Right after setup, you type "what do the documents say?" at the chat prompt and receive a reply. It is unclear whether the chatbot actually read anything.

*Cause.* It did not read the documents. At this stage the document tools have not been built, so no reply can have passed through them. Whatever came back is the model answering on its own.

*Where the work will live.* The project has two components that communicate both ways. Your side of the conversation is handled by the MCP client, and document operations belong to the custom MCP server. Once built, that server offers a tool for reading a document's contents and a tool for updating it. Its documents are document.pdf, spreadsheet.xlsx, report.txt and spec.md. They are held in memory for simplicity, so a missing database is not the explanation; the project requires none.

*What you can verify now.* Ask something that needs no documents and can be checked on sight, for example "what's 1+1?". Make sure the answer really is 2 instead of accepting any response. That correct answer proves that your API key, your dependencies and the chat loop are all functioning. The pair of questions also practices a skill the setup aims to teach: telling whether a reply came through a tool or straight from the model.